**Melio plugin for Claude: can it filter bills, and what does the output look like?**

It can. The Melio plugin on the Claude marketplace looks up both bills and payments by four criteria: vendor, amount, status, or date. It also shows totals for whatever time period you choose, so you could ask for one vendor's bills or for your payment total over a particular month. The results are displayed as cards directly in the chat, which Melio's listing says lets you review the details at a glance.